**50 named contacts or 1,000 filtered ones in Common Room**

Up to 1,000 contacts can be acted on at once in Common Room when they are chosen by segment, filter or signal, provided the filter's fields and values are verified with commonroom_get_catalog rather than guessed. Picking people by name allows 1 to 50, looked up with commonroom_list_objects and saved with commonroom_create_object beforehand if missing. Job-changing champions, taken from moves the seller approved in watchlist, go in by name. A single run uses one of these two forms, never both, under the rules of the contact-actions skill.